**Reviewer's checklist for replies written with /draft-response**

A support lead reading a draft before it is sent can test it against the guidance in /draft-response, a skill in Anthropic's customer-support plugin (anthropics/knowledge-work-plugins).

**Does the tone fit its description?** The skill names a tone for each situation and lists its characteristics.
- A delayed-delivery message is Accountable: honest, apologetic, action-oriented and specific.
- A bad-news message is Candid: direct, empathetic, solution-oriented and respectful.
- An issue or outage message is Urgent: immediate, transparent, actionable and reassuring.
- An escalation message is Executive: composed, ownership-taking, plan-presenting and confident.

**If it acknowledges a bug report, does it follow the skill's fill-in template?**
- It thanks the customer and names the specific impact.
- It confirms that the issue was escalated to engineering and states the priority level.
- It lists what is happening, the cause if known, and a workaround if available.
- It promises an update with a resolution timeline by a specific date or time.

**If it declines a feature request, discount or exception, are the steps present?**
- The request and the reasoning behind it are acknowledged.
- The decision is stated honestly, and the reason is explained without dismissiveness.
- Alternatives appear when possible, and the door stays open for future conversation.

**Is it free of what the skill prohibits?**
- There are no corporate buzzwords such as "synergy", "leverage" or "paradigm shift".
- Blame is not deflected to other teams, systems or processes.
- Passive voice is not used to avoid ownership, as in "Mistakes were made".
- Unnecessary caveats and hedging that undermine confidence have been removed.
- Only people who need to be in the conversation are CC'd.
- An email contains one exclamation mark at most, if any.